Mei has write access to a game engine's repository but prefers to work in her personal fork. She opened a pull request from there and assumed her own permissions would be enough for a green check. It stayed pending.

The Claude Approvals check treats a fork's pull request more strictly. If a rule in the policy file, `.claude/approvals.yml`, covers a changed file, the check can pass only after a maintainer other than the opener approves. A maintainer is someone with write access, and since Mei opened the pull request, it has to be a colleague. This holds outside observe mode, where the check instead ends neutral with a title starting **(observe mode)**.

A teammate with write access can approve, for example by commenting `@claude approve` followed by the latest commit's full SHA as the only text. A pull request from a fork requires that SHA.